**One user versus everybody: what are my options for ending new cloud scheduled runs in Claude Enterprise?**

Blocking someone with the IP allowlist (beta) won't do it, since their cloud scheduled tasks keep starting runs. For one person, either remove them from the organization or take away any custom roles that give them the scheduled tasks permission. For all members, an owner turns off the **Scheduled tasks** setting. In claude.ai, open **Organization settings**, go to the [Capabilities settings](https://claude.ai/admin-settings/capabilities) page, and look in the **Remote sessions** section. One exception survives that switch: scheduled tasks that belong to Claude in Slack can keep running.